Amazon Bedrock Model Distillation for Claude, as Anthropic announced it on December 3, 2024, works with two models in distinct roles. Claude 3.5 Sonnet is the "teacher", the model whose knowledge is transferred. Claude 3 Haiku is the "student", the model that receives it. Anthropic said the technique enables customers to run sophisticated tasks, such as retrieval augmented generation (RAG) and data analysis, at a fraction of the cost.